The oss-review skill in the ip-legal plugin of Anthropic's claude-for-legal repository has a checklist titled "Quality checks before delivering." Its first two items concern groundwork. One confirms that the practice profile, the team's configuration written by the plugin's cold-start interview, and any OSS (open source software) policy were loaded. The other confirms that the deployment model was established before obligations were classified. The deployment models the skill recognizes are SaaS, distributed binary, internal only and embedded.